**Q: How do I tell from `prefix_diff.py` whether we lost one block, whole turns, or just had the prompt change?**

Read the path that opens each attribution line. The script diffs consecutive Claude API requests to find edits that invalidate thinking blocks on models with preserved thinking, such as Claude Sonnet 5.5. Three line openings cover your cases:

```text
system[0] changed at char 53
messages[2] (user) content[1] (text) removed
messages[1..2] removed (assistant, user)
```

The first came from a system prompt that gained a current-time stamp, with the difference starting at character 53. The second points to a single text block inside a user message, here a reminder that was stripped. The third gives a range of messages with their roles, meaning that whole turns were dropped.